When standard scVI over-corrects biological signal, when different technologies produce very strong batch effects, or when an analysis must pull "system" effects apart from biological variation, a different model is available. For those three scenarios, the `batch_correction_sysvi.md` reference in the bio-research plugin's scvi-tools skill points to a method that extends scVI. That method is System Variational Inference, abbreviated sysVI.